**Our service calls the Claude Messages API with plain cURL requests and, in one script, the Python SDK's normal `create`. Is the special thread helper required for message threads?**

It isn't. A message thread (beta) is the Messages API briefly keeping a conversation on the server so later requests carry only new messages, and it is switched on by one request field, `thread`, on `POST /v1/messages`. In Python, call `client.beta.messages.create` with `betas=["message-threads-2026-08-12"]`. From cURL, send that value as a header:

```
anthropic-beta: message-threads-2026-08-12
```

Both the beta and the `thread` field go on every request of the thread. Skipping the helper means your code takes over its bookkeeping: you store the conversation history yourself and resend all of it in a new thread whenever the API can't continue the old one.